One inquiry brings a contract manufacturer three kinds of line: a drawing based on an older part, a part described only in writing, and a bare 3D file. The estimator needs the risks of each spelled out. Gate 3, the review stop in the Claude for Manufacturing plugin's rfq-to-quote skill, adds disclosures by path. Path B adapts a different part's prior model, so Claude shows that model and its version, each parameter *from → to* with its drawing view and zone, and that the prior model's version did not move, or else the fallback to C2 (building from the drawing) and its reason. Path A, text only, shows every dimension as `from_text` and states that the line is a ROM, a rough order of magnitude, only. Path C1, a STEP file without a drawing, states that the STEP import is unverified and presents every feature as a reading to confirm.